An organization verified through Anthropic's verification programs can run Claude Mythos 5.2 on the Claude API, Amazon Bedrock, Google Cloud, or Microsoft Foundry. Both Google Cloud offerings, Anthropic managed and Google managed, include it, and Claude in Microsoft Foundry provides it on Anthropic infrastructure. Bedrock requests use an inference profile ID. On the remaining platforms, the name to send is `claude-mythos-5-2`.